A listed observability platform spares you three fields when you set up a Claude OpenTelemetry destination: the Claude Console asks for that platform's own details, an API key for example, in place of **OTLP endpoint URL**, **Request headers**, and **Traces endpoint URL**. For a platform that isn't on the list, you fill in the first two yourself and add the optional third when it's needed. The **Provider** choice that lets you enter them is **Custom**.